# Design note: a tool for rolling back approved spend limit increases

**Purpose.** An admin wants to review limits that were granted through members' increase requests and return selected members to their inherited defaults. The tool uses the Claude Enterprise Admin API, a public beta for Enterprise organizations with usage credits enabled. Its key needs `read:spend_limits` for the lookups and `write:spend_limits` for removal.

**Collecting requests.** The tool calls `GET /v1/organizations/spend_limit_increase_requests` with these query parameters:

- `status[]`: `approved`. The other values are `pending` and `denied`; the parameter is repeated for several values and defaults to all.
- `actor_ids[]`: optional `user_...` IDs to narrow the run to chosen requesters.
- `limit`: anywhere from 1 to 1000, with 20 as the default.
- `page`: the `next_page` value from the previous response.

**Cursor handling.** Filters are fixed for a whole run, because a cursor sent with different `status[]` or `actor_ids[]` values returns 400 "page cursor does not match current query parameters". On 400 "page cursor was issued by a different API version; restart pagination", the tool drops its cursor and begins from the first page.

**Inspecting the limit.** For each member, `GET /v1/organizations/spend_limits/effective` supplies a SpendSummary row whose `spend_limit_id` names the limit in force. The tool passes that `spl_` ID to `GET /v1/organizations/spend_limits/{spend_limit_id}` and checks the returned SpendLimit's `scope`. A 404 means that the ID isn't found in the organization.

**Removing it.** Only per-user rows proceed to deletion:

```bash
curl -X DELETE "https://api.anthropic.com/v1/organizations/spend_limits/spl_01RsTuVwXyZaBcDeFgHiJk" \
  -H "x-api-key: $ANTHROPIC_ADMIN_KEY"
```

Success returns an object of type `spend_limit_deleted` with the `id`, and the member inherits the seat-tier, group or organization default again. Those inherited rows are skipped, since deleting one returns 400 "Only per-user spend limits can be deleted via this endpoint."